**Permissions and ethical walls when Claude works with law-firm time data**

User permissions, firm settings, ownership restrictions, and ethical walls continue to apply when Claude looks up a matter, summarizes time, starts a timer, or edits a time entry in a law firm's timekeeping workspace. That is the condition stated in the Claude marketplace listing for PointOne, a timekeeping and billing-compliance platform for law firms. The listing attaches these four limits to all actions performed through the PointOne connector.